`re.search` with `re.DOTALL` is how the Python ticket routing example pulls XML-tagged parts out of Claude's response text, held in `summary_and_intent`. One pattern targets `<summary>` and a matching one targets `<intent>`. On a match the code keeps `group(1)` and strips it; with no match the value is an empty string.

```python
import re

summary_match = re.search(
    r"<summary>(.*?)</summary>", summary_and_intent, re.DOTALL
)
summary = summary_match.group(1).strip() if summary_match else ""

intent_match = re.search(r"<intent>(.*?)</intent>", summary_and_intent, re.DOTALL)
intent = intent_match.group(1).strip() if intent_match else ""
```